The Tasks and Events WG (Working Group) owns Tasks, general event delivery, and callback mechanisms in the Model Context Protocol (MCP). Proactive task-status and completion notifications belong to it as well. The MCP Agents Interest Group does not own these topics. Its part is to provide use cases and requirements as input to the Tasks and Events WG, which it lists as a related group.